**A service account's workspaces, viewed and extended from Go**

The type `anthropic.ServiceAccountWorkspaceMember` is what the path /v1/organizations/service_accounts/{service_account_id}/workspaces deals in. A GET there produces a `*pagination.PageCursor` of those members, and the Anthropic Go SDK call is `client.Organization.ServiceAccounts.Workspaces.List`. A POST there adds a workspace for the organization's service account and produces one member; that call is `client.Organization.ServiceAccounts.Workspaces.Add`. Each receives the service account ID as its string argument.

```go
// query is an anthropic.OrganizationServiceAccountWorkspaceListParams
page, err := client.Organization.ServiceAccounts.Workspaces.List(ctx, serviceAccountID, query)

// body is an anthropic.OrganizationServiceAccountWorkspaceAddParams
member, err := client.Organization.ServiceAccounts.Workspaces.Add(ctx, serviceAccountID, body)
```